**How token claims map to issuer settings in self-hosted Claude Managed Agents**

An OIDC token sent to a self-hosted Claude Managed Agents server is matched against an `auth.issuers` entry in the settings file. Its `iss` claim has to be identical to `issuer_url`, and its `aud` claim carries a value from `audiences`. A caller whose groups match several mappings receives the highest of `admin`, `developer`, or `user` that matched; those mappings live in `roles`. Below, someone in both `cma-admins` and a group matching `eng-*` becomes `admin`.

```yaml
roles:
  - group: cma-admins
    role: admin
  - group: "eng-*"
    role: developer
```